Needing the exact setter on a builder is no reason to write a helper program that enumerates members by reflection. With the Anthropic Java SDK for the Claude API, that program's first build takes long enough to be backgrounded in many environments, and the result is repeated polling. The quicker route is to look up names from the command line, code with them, and let the compiler's `cannot find symbol` message expose mistakes. The lookup tools are `javap` and `jar tf` piped to `grep -i`.

```
javap -classpath <jar> com.anthropic.models....
jar tf <anthropic-java-core jar> | grep -i <term>
```